One approval and one rejection show how a signed ceiling, the maximum network access a kind of agent may hold, decides an agent's requests for more access. A read-only curl rule for `example.com` fits the ceiling, so the reviewer's terminal prints a line ending `approved (within_ceiling)`. A rule for `api.github.com` does not fit, so its line ends `rejected (outside_ceiling)` and the stated reason is a counterexample from OpenShell's prover. Both proposals come from the first session's agent after it is blocked on each host. This sequence opens the openshell-policy demo in anthropics/claude-quickstarts, started with `make demo`.